A graduate student building a desktop automation agent has a text-only language model and no budget to train one that reads screen images. He assumes that controlling a Windows PC requires an image-recognition pipeline or a specially tuned model, and he is ready to drop the idea.

Windows-MCP takes a different route, according to its listing in the Claude marketplace. Under the heading "Use Any LLM (Vision Optional)," the listing says that the project does not rely on traditional computer vision techniques or on fine-tuned models, and that it works with any LLM (large language model). Vision is optional rather than required. The listing adds that this design reduces complexity and setup time. By that account, the student can pair Windows-MCP with the model he already has instead of training a new one.